**Q: My Mac already has `python3` built in, so I can skip installing Python for the computer-use-best-practices quickstart, right?**

No. The computer-use-best-practices quickstart in anthropics/claude-quickstarts requires Python 3.11 or later, and its README notes that the `python3` shipped with macOS is 3.9 and will not work. Install a newer interpreter first, for example with `brew install python@3.13` or the installer from python.org. Then use that interpreter to create the virtual environment:

```bash
# Replace `python3.13` with whatever 3.11+ interpreter you installed.
python3.13 -m venv .venv
source .venv/bin/activate
```

Version 3.13 is only the example here, and any 3.11+ interpreter satisfies the requirement.